**Does Ruby's pattern matching work on objects from the Anthropic SDK? And does it cover every field?**

It works for known fields. Every parameter and response object in the Anthropic Ruby SDK inherits from `Anthropic::Internal::Type::BaseModel`, which supports destructuring in the form `obj => {prop: prop}`. To reach all fields, including ones the SDK doesn't know, use bracket access, `obj[:prop]`:

```ruby
anthropic = Anthropic::Client.new
message = anthropic.messages.create(
  max_tokens: 1024,
  messages: [{role: "user", content: "Hello, Claude"}],
  model: Anthropic::Model::CLAUDE_OPUS_5_6
)

message => {content: content}             # known field
puts(message[:my_undocumented_property])  # unknown field
```

Here `content` is a known field of the message, and `:my_undocumented_property` stands in for whatever unknown field you want to read.